# Two Warning Banners in `/policy-diff`, Compared

The regulatory-legal plugin in anthropics/claude-for-legal includes `/policy-diff`, a skill that diffs a regulatory change against an organization's policies. It instructs Claude to print either of two banners above the header, and each has a matching handoff to `gap-surfacer`, the skill that receives the gaps.

| | Scope limitation | Rule status unverified |
|---|---|---|
| Cause | The user asks to exclude a policy section, requirement or category | A red flag suggests the rule may not be in force, and no tools are connected to verify it |
| Opening words | "⚠️ SCOPE LIMITATION" | "⚠️ RULE STATUS UNVERIFIED" |
| Message | The section was excluded at user request, the diff does not reflect the full policy, and gaps in the excluded area are not identified | Final rules are frequently stayed, enjoined, delayed or rescinded after publication, so compliance dates should not be treated as binding until confirmed at the Federal Register docket or with outside counsel |
| Further marking | The banner is carried to every downstream artifact and appears verbatim on gap tracker entries | Every due date is tagged `[due date per published rule — status unverified]` |
| Handoff | `gap-surfacer` is told not to represent the diff as a complete compliance picture | The item is marked `status_verified: false` |

The two warnings guard against different errors. With an exclusion, Claude complies because scope belongs to the user, and it also explains the effect: dropping vendor management makes the diff report "no policy addresses vendor management", a worse result than displaying the gap. The skill reasons that an undisclosed exclusion would look like concealment in discovery. The `status_verified: false` mark keeps a published date alone from sending an item to an Overdue bucket.